**Q: Our team is debating whether to build an agent or a workflow with Claude on Vertex AI. Is there a course lesson that compares them?**

Look at "Workflows vs agents", the last lesson of the "Agents and workflows" module in the Claude Academy course "Claude with Google Cloud's Vertex AI". The module starts with a lesson that shares its name, then gives a lesson each to three kinds of workflow: parallelization workflows, chaining workflows and routing workflows. "Agents and tools" and "Environment inspection" follow, ahead of the comparison lesson. A quiz on agents and workflows closes the module, which is the last topic module before the final assessment.